Credits are charged per enriched row when a lead-data connector is used, so an owner running Anthropic's small-business plugin should be told how many rows are involved and asked for approval before enrichment starts. The question is asked a single time in each run. This does not place one vendor above another; the plugin's `shared/connector-neutrality.md` file, which sets the requirement for metered connectors, calls it an approval gate.